Scrolling back through a chat to collect the flagged cells is a loose way to carry findings into a spreadsheet. A tighter method is to request, as the last step in Claude Cowork, a single paragraph with the cell references. That text is then pasted into the sidebar of Claude for Excel while the workbook is open. It can be as short as the key earnings figures, the flag on Assumptions!C7, and the next request.